Picking a model for a solar-installation quoting agent, a developer on Claude Platform on AWS has Claude Mythos 5.1 and Claude Fable 5.2 on the shortlist. Installers need a line on screen saying which roof or pricing data is being checked.

Only one candidate supports that there. The feature is progress updates, brief notes that Claude writes between tool calls. On Claude Platform on AWS, it is in beta on the Messages API for seven models: Claude Fable 5.2, Claude Fable 5.1, Claude Fable 5, Claude Opus 5.6, Claude Opus 5.5, Claude Sonnet 5.6 and Claude Sonnet 5.5. The list has no Claude Mythos model, which leaves Claude Fable 5.2.

To turn it on, each request sets `thinking.display` to `"updates"` and sends the beta `thinking-display-updates-2026-08-18`. The app displays any thinking block that contains text.